Configuring a client from the environment is the pattern that the Rust and Java SDKs share for Claude Platform on AWS, the service Anthropic runs through AWS infrastructure. Rust calls the helper directly on the client type once the `aws` feature is added with `cargo add anthropic --features aws`:

```rust
anthropic::platforms::aws::Client::from_env()?
```

Java calls the helper on a backend and hands the result to a builder. That backend, `com.anthropic.aws.backends.AwsBackend`, requires `com.anthropic:anthropic-java-aws`, whose version must equal that of `anthropic-java`:

```java
AnthropicOkHttpClient.builder().backend(AwsBackend.fromEnv()).build()
```